The Models API is the part of the Claude API that lets developers query a model's limits and capabilities from code. A program that works with Claude Sonnet 5.6 (`claude-sonnet-5-6`), for example, can use it to ask the platform about that model programmatically. Its reference page for listing models is located at https://platform.claude.com/docs/en/api/models/list.